**The `/webinars/{webinarId}/panelists` endpoints**

`/webinars/{webinarId}/panelists` is where the Zoom Meetings API manages a webinar's panelists. GET lists them, POST adds them, and DELETE on this bare path removes all panelists. Taking off only one requires the longer path ending in `{panelistId}`. The Meetings endpoint inventory of the Zoom plugin in Anthropic's knowledge-work-plugins repository assigns these operation IDs.

```
GET    /webinars/{webinarId}/panelists               webinarPanelists
POST   /webinars/{webinarId}/panelists               webinarPanelistCreate
DELETE /webinars/{webinarId}/panelists               webinarPanelistsDelete
DELETE /webinars/{webinarId}/panelists/{panelistId}  webinarPanelistDelete
```